Birdwatching clubs publish their sighting reports as webpages and PDF bulletins, and Marta's hobby app answers members' questions about them. Her current approach is a script that downloads each link, strips out the text, and pastes it into the prompt for Claude. The script breaks whenever a club posts a PDF instead of a page.

The Claude Platform feature for this job is the web fetch tool. Anthropic launched it in beta on September 10, 2025, and it let Claude retrieve the full content of specified webpages and PDF documents. Both of Marta's formats are covered, and she already knows which addresses matter, so they can be the specified targets. Because Claude retrieves full content rather than an excerpt, the tool can stand in for her download-and-paste step. The September 2025 launch was a beta release.